**Q: I'm new to Claude Code. What exactly is a routine, and what do I have to set up for one?**

A routine is a Claude Code automation that you configure a single time and then let run. The configuration includes a prompt, a repo and connectors. After that, the routine can start in three ways: on a schedule, from an API call, or in response to an event. Anthropic, which introduced routines in research preview on April 14, 2026, gave this prompt as an example of the scheduled kind: "Every night at 2am: pull the top bug from Linear, attempt a fix, and open a draft PR." The event-driven kind started with GitHub repository events.